A CAD scripting tool has a dropdown that lets engineers change model in the middle of a session. The developer wants to show a warning only when choosing Claude Opus 5.5 would discard earlier reasoning.

The rule depends on which model produced the `thinking` blocks in the history. Claude Opus 5.5 reads blocks from Claude Opus 5, from earlier Opus, Sonnet and Haiku models, and from Claude Sonnet 5.5 and Claude Haiku 5.5, on every platform that offers both models. It reads none from Claude Fable or Claude Mythos models.

The warning therefore belongs on sessions that used Fable or Mythos. Going from Claude Fable 5.1 to Claude Opus 5.5 counts as a downgrade: the Claude API drops the blocks, reported as `model_binding_mismatch` with the beta header on, and returns 200 with `prefix_mismatch_behavior` set to either `"error"` or `"drop_block"`. No error will prompt the warning.